**Claude Sonnet 5.5 refuses `"disabled"`. What's the nearest thing to no thinking on it?**

Switch the `thinking` type to `"between_tools"`. Claude Sonnet 5.5 returns a 400 error for `"disabled"`, but it accepts this value, which skips up-front thinking. Progress updates come back with text.

```json
{
  "thinking": {"type": "between_tools"},
  "output_config": {"effort": "medium"}
}
```

Three limits apply in the Messages API:

1. The type takes no other fields inside `thinking`. Adding `display` gives a 400 error.
2. Effort, set at `output_config.effort`, must be `low`, `medium`, or `high`. At `xhigh` or `max` the request returns a 400 error.
3. Claude Sonnet 5.5 is the only model that accepts it. Every other model returns a 400 error, so change the value whenever you change the model.